# Two ways to surface Zoom AI Companion: Android indicator and iOS alert compared

The meeting-sdk skill of the Zoom plugin for Claude, found in anthropics/knowledge-work-plugins, documents two use cases for AI Companion, Zoom's in-meeting AI features, in apps built on the Zoom Meeting SDK. One is written in Java for Android and the other in Swift for iOS.

| | Android | iOS |
|---|---|---|
| Function | `updateAICompanionUI()` | `showAICompanionInfo()` |
| Purpose | Display AI Companion status | Inform users about AI features |
| Checks whether AI Companion is enabled | Yes | No |
| Features checked | `SMART_SUMMARY` | `.smartSummary`, `.smartRecording` |
| Output | Indicator and summary badge | Alert titled "AI Companion" |
| Negative case | Indicator set to `View.GONE` | No alert |

The Android version nests its checks on an `InMeetingAICompanionController`:

```java
if (aiController.isAICompanionEnabled()) {
    aiIndicator.setVisibility(View.VISIBLE);
    if (aiController.isFeatureAvailable(AICompanionFeature.SMART_SUMMARY)) {
        summaryBadge.setVisibility(View.VISIBLE);
    }
} else {
    aiIndicator.setVisibility(View.GONE);
}
```

An enabled AI Companion is enough for the indicator, while the badge also requires Smart Summary.

On iOS the two tests are independent, and each adds a label to a list:

```swift
if aiController.isFeatureAvailable(.smartSummary) {
    features.append("Meeting Summary")
}
if aiController.isFeatureAvailable(.smartRecording) {
    features.append("Smart Recording")
}
```

The label for Smart Summary is "Meeting Summary". Only a non-empty list produces the alert, which names the active features separated by commas.

Both patterns address a person looking at a screen. That matches a limit in the plugin's AI Companion reference, which lists "No bot support" with the note "Meeting SDK is for human use only".